**My Agent SDK options point at local directories and lean on `CLAUDE.md`. Do both carry over as-is to Claude Managed Agents?**

Neither does. Both inputs change form in Claude Managed Agents (beta).

Directories come first. The Claude Agent SDK takes local paths through `cwd` and `add_dirs` (`additionalDirectories` in TypeScript). In Managed Agents you upload or mount the files as session resources instead.

Instructions get consolidated. What the SDK drew from `system_prompt` (`systemPrompt` in TypeScript) and the `CLAUDE.md` hierarchy becomes one `system` string on the agent, spelled `System` in C# and Go and `system_` in Ruby. In Python:

```python
agent = client.beta.agents.create(
    name="weather-agent",
    model="claude-opus-5-6",
    system="You are a concise weather assistant.",
)
```

Changing that string later is an agent update, which yields a new server-side version.